Olu builds lesson materials for a tutoring company. His script asks a model in one prompt to decide which exercises a topic needs and to write them all, and he would like to see the plan on its own before any writing happens.

The orchestrator-workers pattern in the Claude Cookbook recipe of December 19, 2024 separates those jobs into two phases. During the analysis and planning phase, an orchestrator LLM receives the task and its context, analyzes which approaches would be valuable, and generates structured subtask descriptions in XML. During the execution phase, worker LLMs carry out those subtasks.

The recipe's Python code pulls the plan out of the orchestrator's reply before any worker is called:

```python
analysis = extract_xml(orchestrator_response, "analysis")
tasks_xml = extract_xml(orchestrator_response, "tasks")
tasks = parse_tasks(tasks_xml)
```

Here `extract_xml` and `parse_tasks` are the recipe's own helper functions for reading XML.